How many tries does it take to answer one message? The maintainer of a stand-up comedy writing assistant can't tell. His Claude client resends declined jokes to backup models, and he wants a log entry for each individual try.

The resending comes from client-side fallback, which is in beta on Claude Platform. It is a piece of SDK middleware that takes a refused request and retries it on the models in the developer's list. To observe each attempt, he adds a second SDK middleware of his own that writes the log entry.

Registration order decides whether this works. Middleware that is registered after the client-side fallback middleware sees every request, so the logger goes second: first the fallback middleware, then the logging middleware. In that position it records the original request and each retry as separate entries.